A custom OpenTelemetry (OTEL) collector is an endpoint that an organization operates to receive the audit trail from Claude for M365, the add-ins for Excel, PowerPoint, Word, and Outlook. The trail includes prompts, tool inputs and outputs, and document references. Because the organization runs the collector, it controls retention and encryption and can feed the data into a SIEM or an observability platform. The capability is open to Claude Enterprise organizations and to direct-provider deployments on Amazon Bedrock, Google Cloud Vertex AI, Microsoft Foundry, or an LLM gateway.